**Packages install, but staging is unreachable**

Siobhan's post-deploy job downloads its dependencies without trouble and then can't reach her company's staging server.

The job is a Claude Code cloud scheduled task (research preview) using the **Default** cloud environment. That environment has **Limited** network access with **Allow package managers** checked, so its runs reach the default allowlist: package registries, cloud provider APIs, container registries, and common development domains. Her package registry is covered, and her own server is not.

A task that must reach your own services directly, or any domain outside that list, needs different network settings before it runs. Siobhan has two options. She can edit the environment's network access, or she can create a separate environment first and select it under **Cloud environment** for this task.